Removal of a feature from the Model Context Protocol (MCP) specification places no obligation on an MCP SDK to drop that feature from its releases. The specification's feature lifecycle decides when a feature leaves the specification, while the timeline for dropping the feature from an SDK is governed by that SDK's own revision-support policy.